**One upstream event, two MCP subscriptions**

Suppose a single incident matches two webhook subscriptions that point at the same endpoint. The endpoint receives two POSTs that name the same upstream event, and both count as deliveries to be processed. Discarding the second as a duplicate would be a mistake. For this reason the MCP Events Extension (SEP-3415, created 2026-10-05) requires that any deduplication keyed on the event's identifier be scoped per subscription. The identifier is the `eventId` field in the body, and the scope comes from the `X-MCP-Subscription-Id` header.